Problems is the third section of a 3P update (Progress, Plans, Problems) in the format defined by the internal-comms skill of Anthropic's anthropics/skills repository. It covers anything that is slowing the team down. The skill's guide offers several examples: having too few people, bugs or blockers that prevent the team from moving forward, and a deal that fell through.